**Omitted matcher versus `"*"` in FileChanged**

A Claude Code `FileChanged` hook group that handles dynamic `watchPaths`, the absolute paths returned by hooks at run time, should omit its matcher. The matcher still filters which groups run, and an omitted one matches every watched file while adding nothing to the watch list. A `"*"` matcher matches every file as well, but Claude Code registers it in the watch list as a literal file named `*`. The script path below is a placeholder:

```json
{
  "hooks": {
    "FileChanged": [
      {
        "hooks": [
          { "type": "command", "command": "/path/to/handler.sh" }
        ]
      }
    ]
  }
}
```